**Q: My OAuth sign-in from the MCP Inspector CLI fails somewhere, and I can't tell at which step. I tried `--oauth-debug` on another server and saw nothing at all. Is the flag broken?**

Probably not. `--oauth-debug` prints each OAuth step to stderr as it happens: protected-resource metadata, authorization-server metadata, client registration, the authorization URL, and the token request and response. Every request and response gets one `[oauth]` line, so the last line printed is the step that broke. Tokens, codes, PKCE verifiers and client secrets are redacted.

Silence has a simple explanation: a run whose stored token is still valid makes no OAuth requests. Add `--relogin` to trace a fresh sign-in, keeping in mind that it deletes the server's stored OAuth state and can revoke the grant unless you add `--no-revoke`.

```bash
mcp-inspector --cli https://api.example.com/mcp --transport http \
  --method tools/list --oauth-debug --relogin
```